Switching a search from cosine similarity to Euclidean distance leaves the order of results unchanged when the vectors are Voyage AI embeddings. Replacing cosine similarity with the dot product changes nothing about the scores either, because the two are equivalent here, though the dot product is faster to calculate. One property explains both results: every Voyage AI embedding, the numeric vector that represents a text, is normalized to length 1. Any of the three functions is therefore a valid choice, and dot-product similarity is the quicker substitute for cosine similarity.